No deduplication protects a client that resends history on a Claude API message thread (beta). Claude's last reply is already stored, and placing it at the start of the next request produces an error. Other repeated messages may be accepted and show up twice, or may fail the request. The safe payload is whatever came after the last response, typically a `user` message with a fresh question or with `tool_result` blocks for the preceding `tool_use`. That payload is the `messages` value of the continue request.